Who will read the piece, by role, seniority, industry and company stage, is one of four questions Claude is told to settle before drafting branded content. The others are what kind of content it is (email, presentation, proposal, social post, message and so on), which message pillars supply the key messages, and what specific requirements exist, such as length, format or tone overrides. These checks form the opening analysis step of brand-voice-enforcement, a skill in the Brand Voice plugin from Tribe AI for Claude Cowork.